A user complains that the agent launched straight into tool calls with no word about its plan, then went quiet for a long while. Claude Fable 5.2 does sometimes behave this way, and the gap is felt most when the setting is interactive. Troubleshooting begins on the client side: find out whether the model's reports of what it discovered and what comes next are reaching the application at all. These reports are called progress updates, and they come back as `thinking` blocks.